The `mcp_oauth_validate` endpoint of the Claude API (beta) can be called from curl as a POST with no body. It checks a vault's MCP OAuth credential against that credential's MCP server. The vault ID and credential ID go in the URL, `Content-Length: 0` marks the request as empty, and the Managed Agents beta header accompanies the API version and a bearer API key:

```bash
curl https://api.anthropic.com/v1/vaults/$VAULT_ID/credentials/$CREDENTIAL_ID/mcp_oauth_validate \
    -X POST \
    -H 'Content-Length: 0' \
    -H 'anthropic-version: 2026-10-21' \
    -H 'anthropic-beta: managed-agents-2026-04-01' \
    -H "Authorization: Bearer $ANTHROPIC_API_KEY"
```